# Memories, stores and the `anthropic_beta_memory` data source

The Anthropic Terraform provider, installed from `anthropics/anthropic` and in public beta, manages an Anthropic organization and its Claude Managed Agents resources as code. Its `anthropic_beta_memory` data source reads a memory. A memory is a text document that sits at a path inside a memory store.

Every read starts from the store. The only required argument is `memory_store_id`, a String holding the ID of the memory store that contains the memory, in the form `memstore_...`. The other four arguments are optional: `memory_id`, `find_one_by`, `view` and `betas`.

```hcl
data "anthropic_beta_memory" "notes" {
  memory_store_id = "memstore_..."
  memory_id       = "mem_..."
}
```

A memory has both a location and an identity, and the two behave differently.

The location is the read-only `path` attribute, a hierarchical path within the store such as `/projects/foo/notes.md`. A path always begins with `/`, is case-sensitive, is unique within its store and can be at most 1,024 bytes long.

The identity is the memory ID, written `mem_...`. It appears twice in the schema, once as the optional `memory_id` argument and once as the read-only `id` attribute, and both hold the ID of the memory to retrieve. Retrieving, updating or deleting a memory is done by passing this ID. It stays the same when the memory's path changes, so the configuration above keeps pointing at the same document after that document moves to a new path.